Marisol runs a small bakery, and whenever she opens Claude she hesitates over where to begin. A question about flour substitutions feels like a chat, but it sometimes grows into a costing spreadsheet, and she dislikes guessing in advance which kind of job she has.

The unified Claude experience removes that decision. In it, chat and Claude Cowork share a single conversation, so she doesn't pick one of them before beginning a task. Marisol opens Claude, describes what she needs in the message box, and Claude either answers the quick question or takes on the multi-step work.

The unified experience is available on Pro, Max, and Ultra plans on web, desktop, and mobile, and on Team and Enterprise plans where **Chat and Cowork unified** is turned on. If her message box still shows both **Chat** and **Cowork** options, her account doesn't have it yet.